An online judge for programming contests lets entrants pick their language, and its grading agent must fetch libraries for each one inside a restricted sandbox.

With Claude Managed Agents (beta), a cloud environment using `limited` networking and `allow_package_managers` set to `true` reaches these hosts, besides code and container hosts:

- Node.js: `registry.npmjs.org`, `registry.yarnpkg.com`, `nodejs.org`
- Python: `pypi.org`, `files.pythonhosted.org`
- Rust: `crates.io`, `index.crates.io`, `static.crates.io`, `static.rust-lang.org`
- Go: `proxy.golang.org`, `sum.golang.org`, which accept only some `GET` and `HEAD` requests
- Java: `repo1.maven.org`, `repo.maven.apache.org`, `services.gradle.org`, `plugins.gradle.org`, `plugins-artifacts.gradle.org`
- Ruby: `rubygems.org`, `index.rubygems.org`
- PHP: `packagist.org`, `repo.packagist.org`
- Ubuntu apt: `archive.ubuntu.com`, `security.ubuntu.com`, `ppa.launchpad.net`

Anthropic maintains this list and may change it. A host outside it belongs in `allowed_hosts`. Contest submissions are untrusted input, so a successful prompt injection could copy files out through an allowed host.